# Pre-launch checklist for an agent that keeps dynamic workflows on

Use this list before shipping a Claude Managed Agents (beta) coordinator of the `multiagent_20261001` type that will process large batches, for example several hundred product manuals. Dynamic workflows let such an agent start a workflow run, which copes with many-piece work better than a roster of subagents does.

1. **The `workflows` setting is written out.** The feature is already on if the agent was created, or moved to this type, with the field missing or set to `null`, and an update sending `workflows: null` also enables it. State the setting explicitly even though the default matches the intent.

2. **The `system` prompt says when to start a run.** The setting grants the ability and the prompt line governs its use, so one should not ship without the other.

3. **That prompt line has a condition.** "Start a workflow run when a request covers hundreds of manuals" qualifies. "Always start a workflow run" does not.

4. **Someone has decided whether self-defined agents are acceptable.** By default this type enables `subagents` together with `subagents.inline_agents`, which allows the coordinator to define agents on its own and delegate to them. No change is needed if the team wants that behavior.

5. **If they are not acceptable, both places are closed.** With workflows on, the value `{"type": "disabled"}` goes on `inline_agents` under `subagents` and again on `inline_agents` under `workflows`. Setting only the first leaves the job half done.

6. **The workers are listed.** After step 5, the workers belong in `workflows.predefined_agents`.